The API's prefix check asks one question about a thinking block, the block that holds the model's reasoning: has anything before it changed since the model produced it? Its scope is the `system` prompt, the `tools`, and every earlier message. On Claude Fable 5.2 and Claude Mythos 5.2, a failed check makes the Claude API return a 400 error, a breaking change from Claude Fable 5.1. The error message says:

```
The block is bound to a different conversation
```